# Why a subagent and your own turn can have different cache lifetimes in Claude Code

A subagent's request and the message you just typed may keep their cached prompt for different lengths of time. The reason is that the cache lifetime (TTL) is chosen request by request, not once per session. Work that happens outside your conversation, such as compaction, session titles, forks, workflows, in-process teammates, and subagents, belongs to the bucket called "everything else." Your interactive turns, `claude -p` runs, Agent SDK turns, and their inline helpers belong to the other fixed bucket, "main conversation." No request falls outside these two.